`--base-url` and `ANTHROPIC_BASE_URL` don't determine where the `ant` CLI sends requests for Claude Models on Google Cloud (Anthropic managed). The CLI sends that traffic to neither address. The SDK client for this offering likewise ignores `ANTHROPIC_BASE_URL`. The offering has its own base URL setting: `ANTHROPIC_GOOGLE_CLOUD_BASE_URL` in the environment, or `--google-cloud-base-url` on the command line. Left unset, the base URL is derived from the project, location, and workspace ID.